**How to off-board a user who signed in to other apps with Claude**

This procedure is for organizations on Claude Team or Enterprise plans. It concerns signing in to other apps with Claude, a beta feature through which a user enters another app with their Claude account.

One rule shapes the procedure: the link between an app and a Claude account is the user's. The organization does not own it. When a user is removed from the Claude organization, the apps they signed in to remain linked, and their accounts with those apps remain open.

1. **Find out which apps are involved.** Claude doesn't show owners a list of the apps that users have signed in to with their Claude accounts, so the names have to come from somewhere else, such as the departing user.
2. **Remove the user from each app.** Treat every app as its own off-boarding task. Nothing in the Claude removal unlinks an app or closes an account there.
3. **Remove the user from the Claude organization.** This step covers Claude membership only as far as these apps are concerned, and it does not replace step 2.

A common mistake is to perform only the last step and consider the job finished. Suppose an analyst used her Claude account to sign in to two apps that her team works in. After an owner removes her from the Claude organization, both links are still in place and both app accounts still exist. Her off-boarding is complete once someone has removed her from each of the two apps.